# Troubleshooting: Claude in Chrome is blocked after deploying managed-mcp.json

**Symptom.** An organization deploys `managed-mcp.json`, the file that takes exclusive control of which MCP servers Claude Code uses, and the built-in Claude in Chrome server no longer runs in Claude Code terminal sessions.

**Cause.** This is the default behavior. The Boolean setting `allowClaudeInChromeWithManagedMcp` is `false` unless an administrator changes it, and while it is `false`, a deployed `managed-mcp.json` blocks Claude in Chrome in terminal sessions.

**Fix.** Turn the key on in managed settings:

```json
{
  "allowClaudeInChromeWithManagedMcp": true
}
```

**If Claude in Chrome is still blocked, check three things.**

1. *The version.* The key needs Claude Code v2.1.282 or later.
2. *The location.* The key has Managed scope, so a developer cannot set it in user, project or local settings. It is narrower than that, too: Claude Code takes it only from the managed settings on the device itself. Those are a plist deployed through MDM (mobile device management), an HKLM registry key, or a system `managed-settings.json` file.
3. *The denylist.* The `deniedMcpServers` setting blocks specific MCP servers. An entry there for `claude-in-chrome` keeps blocking the server in terminal sessions even when `allowClaudeInChromeWithManagedMcp` is `true`. Look for an entry like this one and remove it if the block isn't wanted:

```json
{
  "deniedMcpServers": [
    { "serverName": "claude-in-chrome" }
  ]
}
```